A podcast production tool uses Claude Platform on AWS for an assistant that starts long transcription jobs. The developer would like hosts to keep brainstorming episode titles with the assistant while a job is underway, and she wonders whether a Claude Mythos model can do it.

What she needs is async tools on the Messages API, in which a slow custom tool call gets an immediate `status: "running"` result and a final result when the work ends. Claude Platform on AWS supports them on eleven models: Claude Fable 5.2, Claude Fable 5.1, Claude Fable 5, Claude Opus 5.6, Claude Opus 5.5, Claude Opus 5, Claude Opus 4.8, Claude Sonnet 5.6, Claude Sonnet 5.5, Claude Sonnet 5 and Claude Haiku 5.5. No Claude Mythos model appears on that list, so her assistant should use one of the listed Fable, Opus, Sonnet or Haiku models.